**Same brand-new event, two results: `axt-verify run` exited `0`, while `events FILE` exited `3`. Which one is wrong?**

Neither. The event is pending: its index is beyond the latest published checkpoint of the Access Transparency transparency log (in beta), which is normal shortly after an event appears. The two commands settle that state differently.

`run` records the event, verifies it on a later run once a checkpoint covers it, and fails it if that takes longer than 24 hours. `events FILE` has no later run, so it waits up to a minute for a covering checkpoint. If none arrives, it reports the event as not yet covered and exits with `3`.

Run `events FILE` again later. If the same event is still not covered on two runs at least a day apart, escalate as for exit status `1`.